**Choosing the right settings file on an already-managed computer**

When a machine running Claude Desktop is already under Claude Code managed settings, an administrator who wants script-free SSH and WSL previews extends those settings rather than starting new ones, and keeps `parentSettingsBehavior` exactly as it stands. If several MDM policies or managed settings files are present, the highest-ranked one is the place to edit. The key to add there, with the value `true`, is `disableRemotePreviewScripts`.